**Writing a preflight check for computer use tool types**

A gateway that forwards computer use requests to several Claude models can catch a doomed tool version before sending it. The Python below encodes the rules for five models. The model and platform strings are the gateway's own labels, not API identifiers.

```python
EARLIER = {"computer_20251124", "computer_20250124"}

def refused(model: str, platform: str, tool_type: str) -> bool:
    if tool_type not in EARLIER:
        return False  # not an earlier computer use tool
    if model in {"Opus 5.6", "Sonnet 5.6"}:
        return True
    if model in {"Fable 5.2", "Mythos 5.2"}:
        return tool_type == "computer_20250124" or platform != "Amazon Bedrock"
    if model == "Sonnet 5.5":
        return (tool_type == "computer_20250124"
                or platform in {"Claude API", "Google Cloud"})
    raise ValueError("no rule recorded for this model")
```

The first model branch ignores the platform: Claude Opus 5.6 and Claude Sonnet 5.6 return a 400 for the earlier tools even on Amazon Bedrock, and they need the computer toolset, `computer_toolset_20260801`.

In the second branch, Amazon Bedrock is the one place where Claude Fable 5.2 and Claude Mythos 5.2 don't reject `computer_20251124`, while `computer_20250124` fails on every platform. These two models accept the toolset wherever computer use is available, which for Claude Fable 5.2 covers Claude Platform on AWS.

The third branch covers Claude Sonnet 5.5. It is toolset-only on the Claude API and Google Cloud, where `computer_20251124` draws a 400. Amazon Bedrock continues to take `computer_20251124`, and `computer_20250124` has no platform that accepts it.

A `computer_20251124` request that passes the check keeps its familiar shape, since that tool still functions on the models and platforms offering it. Its entry has `name: "computer"` along with `display_width_px` and `display_height_px`, and the handler finds each action in `input.action`.